A consultant supports two factories from one account and types "show my paused quote requests" without saying which factory. Claude for Manufacturing, a reference plugin in anthropics/claude-plugins-official that is not actively maintained, has a rule for this in `shared/replies.md`. When more than one `Plant setup:` page exists and no company is named, the skill asks which plant before reading any page. A company's open work is the page titled exactly `Open work: <company>`, using the same company string as its setup page, and two companies' open work is never merged. Should the consultant start with a third factory that has no setup page at all, the skill still creates the Open work page, titled from the company she names. If she names none, it asks, and it never uses "unnamed plant".